**Skills: the strictest role check for Terraform logins**

Skills (`anthropic_skill`) set the highest bar among Claude Managed Agents resources when the Anthropic Terraform provider uses a login on the Claude API: at least a developer role is needed just to read them. Memory stores and memories sit at the other end and need no developer role. A personal key scoped to a workspace is also limited by its owner's role, and that limit extends to skills and to reading environments.